A developer-tools startup wants its GitHub Actions workflows to start code-review agents on its own server. An engineer copies a configuration written for a company login provider, wildcard group included, and assumes that matching the issuer and audience proves a token came from the startup.

That assumption fails for some identity providers. Google and GitHub Actions, for example, sign tokens for all their customers under a single issuer URL. An outsider can get a token for the audience of your self-hosted Claude Managed Agents server, so only the `roles` entries in the `auth.issuers` entry keep that outsider out.

For single sign-on with such a provider, set `groups_claim` to a claim whose values only your callers hold, such as `repository_owner_id` for GitHub Actions. List each value in quotes as a `group` without `*` or `?`, delete all other `roles` entries, and don't set `default_role`.